**When closing a matter with litigation-legal, does "final exposure" cover more than the settlement check? I'd expect fees to count too.**

They do. In the matter-close skill of Anthropic's litigation-legal plugin, final exposure means the actual cost to the company, which is the settlement amount plus fees plus any injunctive or structural cost. The skill then sets that figure against the initial exposure range recorded at intake, asking "did we call it?" If the matter carried a reserve, a third item is captured: reserve accuracy, comparing the amount booked with the actual amount. That last comparison applies only to matters that were reserved.